# Troubleshooting: Claude Code is installed but does not start properly

These entries cover the terminal version of Claude Code after the installer has finished.

### Symptom: `claude: command not found`

**Cause.** The installer put `claude` on your PATH, the list of directories a shell searches for commands, but the shell you have open has not picked up the change.

**Fix.** Open a new terminal, or reload your configuration with `source ~/.zshrc` or `source ~/.bashrc`. Windows users should close PowerShell and open it again.

### Symptom: "Node version not supported", or a crash on launch with no message

**Cause.** The Node version is below 18, which is the minimum that Claude Code requires.

**Fix.** Check the version, and install a current one if it is older:

```bash
node -v
nvm install --lts
```

### Symptom: on WSL, `claude` runs the Windows Node

**Cause.** The Windows PATH leaks into WSL and overrides nvm, so the Windows copy of Node is used in place of the Linux one.

**Fix.** Put the Linux node at the front of PATH by adding this line to `~/.bashrc`:

```bash
export PATH="$HOME/.nvm/versions/node/$(nvm current)/bin:$PATH"
```

### None of these fixes helped

Generate a diagnostic report:

```bash
claude doctor
```

Run this command from your normal shell and not from inside a Claude session. The report it prints can be attached to a support ticket.